Someone's email address has to be on file before an admin on Claude Platform on AWS sets a monthly spend limit in the Claude Console. Choosing a role, such as all admins, isn't an option on this platform. When only one workspace is being limited, adding a recipient under **Workspace limits** satisfies the requirement. One address can also serve both kinds of limit, organization and workspace, if it goes into **Email recipients** under **Organization limit**.